**Q: When Claude Code makes a new git worktree, my `.env` isn't in it. How do I get it copied over?**

List it in `.worktreeinclude`. A worktree is a fresh checkout, so untracked files like `.env` are absent by default. `.worktreeinclude` names the gitignored files that Claude Code should copy into new worktrees, using `.gitignore` pattern syntax:

```text
.env
```

A file is copied only if it matches a pattern and is also gitignored. Place `.worktreeinclude` at the repository root rather than inside `.claude/`. It is project-only, with no global version, and it is meant to be committed so teammates get the same list.